**`user.message` and `user.interrupt` in Claude Managed Agents**

`user.message` is a Claude Managed Agents event that kicks off, steers or resumes a session. Steering mid-run is allowed, and the agent picks the message up at the next turn boundary. In this call, `$BASE` is `https://api.anthropic.com/v1` and `H` is the array of API headers.

```bash
curl -sS --fail-with-body "$BASE/sessions/$SESSION_ID/events" "${H[@]}" \
  -d '{"events":[{"type":"user.message","content":[{"type":"text","text":"..."}]}]}'
```

To interrupt and redirect the agent, put `{"type":"user.interrupt"}` first and a `user.message` after it in the same `events` array.